A company that wants its people to log in to Claude through a central identity provider can do so on a Team plan, on an Enterprise plan, or in a Console organization that has a parent organization. OneLogin is supported for single sign-on in all three cases. If the company also wants user accounts created, updated and deleted in Claude by the identity provider, that feature is SCIM provisioning, and with OneLogin it is limited to Enterprise plans and eligible Console organizations.